# Pricing a small eval before an effort sweep on the Claude API

A team extracts fields from invoices with the Claude API and wants to test lower effort. Effort is a tradeoff lever, one that exchanges cost for intelligence, so it needs an eval before it can be applied. The dollar figure below is illustrative.

**Inputs.** The team pulls 24 real requests from production logs and freezes them, so every configuration sees an identical set. Hand-written requests would also do. About 20-30 inputs is enough to keep or revert an individual lever.

**Judgment.** The rule is to pick whichever method is cheapest for the workload. Here the output is JSON, so an automated checker confirms that it validates and that the required fields are present. Golden answers to diff against, or a short rubric scored by a person, suit other workloads. A model-graded judge is acceptable when nothing cheaper exists, but it adds API spend of its own.

**Runner.** One script invocation pushes the 24 inputs through one configuration, saves each output with its `response.usage`, and prints pass rate and cost per task. The sweep loops that script over three effort settings.

**Estimate.** The eval spends real money: inputs × configs × baseline cost per task. At an assumed baseline of $0.05 per task, one pass costs 24 × 3 × $0.05 = $3.60, and each repeated trial adds that amount again.

**Reading the result.** In the first pass the lowest setting scores 22 of 24 and the current one scores 23. A single-case gap decides nothing, so the team repeats trials until the difference clears the noise. For the final production cutover it expands to the published bar: around fifty cases and at least five trials per configuration.